**The exemption waits on a request to Anthropic**

On Claude Platform on AWS and Claude Models on Google Cloud (Anthropic managed), the data retention exemption arrives when an eligible organization is set to internal use, following approval for Enterprise Frontier Safeguards (EFS, beta). The Verification Portal doesn't ask about use on these platforms, so the company asks its account team or support to make the setting. With the exemption, an organization that already has Legacy zero data retention can use supported Covered Models under it.